`ANTHROPIC_IDENTITY_TOKEN_FILE` names the file from which an Anthropic SDK client reads GitHub's OIDC token, a JSON Web Token (JWT). In a GitHub Actions job with the Workload Identity Federation (WIF) environment variables set, a client created without credentials reads that file and exchanges the JWT on its first Claude API request. It caches the Anthropic access token that comes back and refreshes it automatically before expiry.